**What arrives first, and what arrives last**

Mei is writing a handler for a travel planner that shows Claude's itinerary while it is being written. Before coding her branches, she wants to know the sequence in which the pieces come in.

She is using response streaming in the Claude API, where a reply is delivered as a series of events. The event types arrive in this order:

1. MessageStart: a new message is being sent.
2. ContentBlockStart: a new block of text, tool use or other content begins.
3. ContentBlockDelta: a chunk of generated text. This type repeats.
4. ContentBlockStop: the current block has been completed.
5. MessageDelta: the current message is complete.
6. MessageStop: information about the current message has ended.

Mei can watch the sequence herself in the Claude Python SDK by adding `stream=True` to `client.messages.create` and printing each event in a `for` loop.